`page` is the cursor parameter of `GET /v1/user_profiles`, the Claude API's beta List User Profiles endpoint. A cursor is a string that marks which page to return. Omit `page` on the first request to receive the first page. Each response includes `next_page`; pass that value as `page` to fetch the following one. A null `next_page` means there are no more results.

```
GET /v1/user_profiles?page=page_MjAyNS0wNS0xNFQwMDowMDowMFo=
```